A tool that manages workspaces and invites in a Claude Console organization has been given a new key, and its requests go through. The previous key still needs to be removed. Because that key is a Console Admin API key, you delete it in the Claude Console on the Admin keys page: https://platform.claude.com/keys/admin-keys. The claude.ai API settings page serves the other kind, Enterprise Admin API keys, which belong to Claude Enterprise organizations.